**Caching comes first, confirmation comes last**

When the aim is a lower cost per request with eval quality held, a Claude app's caching health is checked before anything else, and a prompt audit follows. Next is a staircase walk over model × effort, then a prompt climb with the model frozen, then a down-left re-probe, and finally a registered joint confirm. Adoption gates are pre-registered, and the stopping rules are cost-specific. A budget cap on a loop with some other goal does not trigger this sequence. It is the lever search order that `/claude-api hillclimb` follows for a cost objective.